"OilPriceAPI — Oil, Gas & Commodity Prices" is a plugin in the Claude marketplace on claude.com, and its page carries an "Add to Claude" link for adding it to Claude. The listing calls it "the energy commodity MCP server" and summarizes what it supplies as real-time oil, gas and commodity prices.